The prompt engineering cycle in Claude Academy's course Claude with Google Cloud's Vertex AI has five steps: set a goal, write an initial prompt, evaluate it, apply prompt engineering techniques, and re-evaluate. The last two, applying techniques and re-evaluating, form the loop. You repeat them until you are satisfied with the prompt's performance, and each iteration should show measurable improvement in your evaluation scores.